Junie is the JetBrains coding agent, launched in January 2025 and designed to handle tasks of any complexity for developers. Within JetBrains IDEs (integrated development environments), it acts as a collaborator in a project. According to Anthropic's JetBrains case study, the agent can propose solutions for a task, run and test the code, and explore the entire project.